`count-tokens:rawPredict` is the endpoint that counts tokens for Claude on Google Cloud (Google managed). It serves the beta Token Count API, which reports how many tokens a Message contains, including tools, images and documents, without creating that Message. The full address is:

```bash
https://aiplatform.googleapis.com/v1/projects/$ANTHROPIC_VERTEX_PROJECT_ID/locations/global/publishers/anthropic/models/count-tokens:rawPredict
```

This URL takes the place of the `/v1/messages/count_tokens` path that the Claude API uses for the same operation.